**Q: First agent project! It's a small stock checker on the Claude API. Can it stop and think after each lookup, and still remember its logic when I ask a follow-up?**

Yes to both: an agent using thinking and tools can reason between tool calls and keep that reasoning from one turn to the next.

With adaptive thinking, Claude thinks after a tool result when the result calls for it, on every model that has adaptive thinking. Extended thinking, which is deprecated, does so only with a beta.

Your job is to send the reasoning back. When returning a tool result, include the whole assistant message with every `thinking` and `redacted_thinking` block in order; the tool runner does this for you. For the follow-up turn, check which earlier thinking blocks your model keeps, since that varies by model.